Copying settings by hand into a `.tf` file was how a developer at a climbing-gym membership app planned to bring an existing Claude workspace under Terraform. The Anthropic Terraform provider can import the workspace, and Terraform can write the resource block for him.

He looks up the import ID on the resource's Terraform Registry reference page and adds an `import` block:

```hcl
import {
  to = anthropic_workspace.research
  id = "wrkspc_01AbCdEf23GhIj"
}
```

Next he generates the configuration:

```bash
terraform plan -generate-config-out=generated.tf
```

The generated file can be incomplete for some resources. Secrets and skill files can't be imported, and sensitive URLs are left `null`, so any such values must be added in `generated.tf`. He then runs `terraform plan` to check the result and `terraform apply` to finish the import.